**We've got around 900 scheduled Claude agent jobs across several teams and keep adding more. Will we hit a wall, and what happens if we need extra room?**

You are getting close. Claude Managed Agents supports a maximum of 1,000 scheduled deployments for each organization. A scheduled deployment is the beta feature that lets an agent start sessions on a recurring cron schedule.

The limit is set per organization, so teams in the same organization share those 1,000, and at roughly 900 you have about 100 left. If you need more than 1,000, contact Anthropic support.